**Q: I use auto mode with the sandbox on in Claude Code. When one shell command needs to reach a host, does that host get opened up for every later command too?**

Not with the per-command mechanism. On September 14, 2026, Claude Code 2.1.271 added a per-command `allowed_domains` list to three tools: Bash, PowerShell and Monitor. It was introduced for auto mode combined with sandboxing.

Under that change, the hosts a command needs were reviewed together with the command itself and then opened for that one command alone. Access granted this way did not carry over to other commands. Other hosts were refused, so the command could not use this grant to reach a host that wasn't reviewed with it.